**Q: What do I lose in rfq-to-quote with no ERP, no capability profile, or no Microsoft 365?**

The Claude for Manufacturing skill handles each gap differently. When the ERP (NetSuite or Infor M3) is unavailable, step 5, the provisional bid/no-bid score, and step 6, the pull of cost history and routings, both degrade to document-based comparables. The chain says so rather than quietly producing weaker output. Without the capability profile, step 3 cannot run its constraint check, and rfq-to-quote reports that instead of a clean check that never happened. Without Microsoft 365, the RFQ is accepted pasted or uploaded, and the chain is otherwise unchanged.